A consultant's Rust assistant must talk to tool servers at many customer sites, some freshly updated and some older. He was about to add a settings flag so that each customer could declare which kind they run.

The `rmcp` Rust SDK for the Model Context Protocol (MCP) can negotiate this. The Rust MCP client tutorial (`rmcp` 3.4) connects with `serve_with_lifecycle` in `ClientLifecycleMode::Auto`, where `config` is a `ClientConfig` and `process` is a `TokioChildProcess` transport:

```rust
let session = config
    .serve_with_lifecycle(
        process,
        ClientLifecycleMode::Auto {
            preferred_versions: vec![ProtocolVersion::V_2026_07_28],
            legacy_version: Some(ProtocolVersion::V_2025_11_25),
        },
    )
    .await?;
```

`Auto` first probes `server/discover` for the 2026-07-28 revision. It falls back to the 2025-11-25 `initialize` handshake, which is the legacy version named in the call. The Python and TypeScript tutorial clients behave the same way. After connecting, `session.peer_info()` gives access to the negotiated `protocol_version`.